`tool_result` is the Claude Code OpenTelemetry event that records Model Context Protocol (MCP) tool calls that ran without being interrupted. When `OTEL_LOG_TOOL_DETAILS=1` is set and the logs exporter is enabled, the event carries `tool_name` and `mcp_server_scope`, along with two payloads. The `tool_parameters` payload contains `mcp_server_name` and `mcp_tool_name`, and the `tool_input` payload contains the call arguments.